Replacing a single API method across a code base sounds small, yet a script that does it must recognize every way the method gets called, including inside a lambda. Boris Cherny, who created Claude Code at Anthropic, pointed to aliasing as another complication, since assigning an API to a variable obliges the script to track variables and state. According to Spotify's Niklas Gustavsson, edge cases of this kind are why every one of the deterministic scripts that Spotify wrote to migrate code ended up thousands of lines long.